`limit` is an optional query parameter of List Plugins (`GET /v1/organizations/plugins`) in the Claude API. It sets the number of items to return per page. The default is `20`, the minimum is `1` and the maximum is `100`.

```
GET /v1/organizations/plugins?limit=100
```

List Plugins belongs to the Plugins API, which is open to Claude Enterprise organizations only and closed to Claude Platform (Claude Console) organizations and organizations with HIPAA readiness enabled.